**The person who uses your product may not be able to approve it**

A customer's daily user of your product is not necessarily someone who can connect their Claude organization to your app. Approval takes a person who holds the Admin or Billing role in that organization. Say so inside your product before real customers start linking, so that they know who has to approve. The requirement belongs to Linked billing (Claude Platform OAuth, beta), where one approval creates the connection through which you bill Claude API requests to the customer.